**The plain prompt and managed permission policy**

The plain prompt in Claude Code is an ask that names nothing and that no host answers. Under the sec-default mod it holds over an allow from a person's plugin where managed settings set permission policy. That means any key under `permissions`, or any of `allowManagedPermissionRulesOnly`, `autoMode`, `disableAutoMode`, `isolatePeerMachines`, `sandbox`, `hooks.PermissionRequest` or the `allowModsToOverrideDenyRules` option. The value does not matter, with one qualification: an administrator's `true` on `allowModsToOverrideDenyRules` still lifts the hold.